**Session token in `post-session` behind an Agent Proxy**

*Our Claude Code self-hosted runners sit behind a self-hosted Agent Proxy. Can the end-of-session hook still swap the session token for a push credential?*

Only if the runner registers directly. The `post-session` lifecycle hook, which runs after the Claude Code child exits and before workspace teardown, receives the session access token in `CLAUDE_CODE_SESSION_ACCESS_TOKEN` for session-scoped API calls. Behind a self-hosted Agent Proxy, three uses depend on direct registration: verifying the token, exchanging it, and sending it straight to the Anthropic API. Trading it for a push credential is an exchange, so register the runner directly first. Self-hosted environments are in public beta on Team and Enterprise plans.